A developer testing a price-comparison widget logs Claude's raw response, sees an empty string where reasoning was expected, and starts drafting a bug report. The request went to `claude-opus-5-6` through the Messages API with `thinking: {"type": "adaptive"}`, and this came back:

```json
{
  "content": [
    {
      "type": "thinking",
      "thinking": "",
      "signature": "EosnCkYICxIMMb3LzNrMu..."
    },
    {
      "type": "text",
      "text": "**Apply the 25% discount first, then the $15 coupon.** You'll pay **$81.00**. ..."
    }
  ]
}
```

Nothing is broken. Thinking is Claude's work on a problem before it answers, and its text is hidden by default. The thinking block therefore has an empty `thinking` string along with a `signature`, an encrypted copy of the full thinking. The answer follows in the `text` block, which is what the widget should display. To get a readable summary in the block, add `"display": "summarized"` to the `thinking` setting.